**Someone on my team suggested trying Claude Fable 5.2, and I've never used it. It's pricier, so I assume it has a larger context window than Opus?**

Its context window is 1M tokens, the same as Claude Opus 4.8 and Claude Opus 5.6, and its max output on the synchronous Messages API is likewise 128K tokens. The base price is higher: $8 per million input tokens and $40 per million output tokens, against $5 / $25 for Claude Opus 4.8.

Claude Fable 5.2 has adaptive thinking always on, meaning the model decides how much to think, steered by the effort parameter. Effort defaults to `high` on the Claude API. Its reliable knowledge cutoff, the date through which its knowledge is most extensive and reliable, is June 2026.